An AI once gave Priyanka, a computational geneticist, a confident summary of an analysis with no way to trace how it got there. She redid everything by hand and now doubts she could delegate anything larger.

AI Fluency for Scientists (beta), a Claude Academy course for working life scientists, addresses that doubt. It names three abilities that learners should have by the end. They can get help analyzing sensitive data without sharing the data. They can ask for answers they can check, with the code, assumptions and sources shown. They can also hand off a whole workflow and test whether the result can be trusted.

The second ability answers Priyanka's untraceable summary, and the third answers her hesitation about delegating. The course runs 40 lessons over about 3 hours, mostly as hands-on exercises in Claude.